**Account managed by AWS** is a label that can appear in the Claude Console sidebar, and it settles which customer-managed encryption key (CMEK) procedure fits your organization. If you see it, use the Claude Platform on AWS procedure: create an AWS KMS key in your own AWS account, then attach that key to a workspace. A sidebar without the label points to a separate procedure, titled "Set up CMEK with AWS KMS".